A dental clinic's software vendor calls the Claude API from two places in one codebase. Receptionists use an assistant that drafts replies while a patient waits on the phone, and a job that runs after closing writes reminder messages for the coming week. The vendor's developer planned to compute one response time for the whole product and tune against it.

That single figure would mislead, because it blends traffic that behaves differently. The receptionist path and the after-hours job each need three things of their own: a latency profile showing where their time goes, a ranked list of candidate changes, and a report of results. Streaming, for example, might rank high for the receptionists, who watch text arrive, and not appear at all for the overnight job. Had the codebase carried only one kind of traffic, no split would be needed.